Clients, freelancers and agencies on Upwork each have a dashboard tool named for them when Claude is connected: `upwork__get_client_dashboard`, `upwork__get_freelancer_dashboard` and `upwork__get_agency_dashboard`. For financials, the client tool is `upwork__get_client_financials` and the freelancer tool is `upwork__get_freelancer_financials`. These dashboard and financial tools are part of the Upwork plugin, which connects Claude directly to Upwork.